**Q: I assumed the advisor skill in the TRES Finance plugin just tells you to hand auditors the Ledger Reconciliation and nothing else. Is that so?**

Not quite. The `tres-report-advisor` skill, part of the TRES Finance plugin for Claude Code, says auditors typically want four reports. Asset Roll Forward covers quantity movement, and Cost Basis Roll Forward covers cost basis movement. Ledger Reconciliation supplies the full reconciliation package. Organization Wallets (API type `INTERNAL_ACCOUNTS`), the wallet/account inventory, serves as the wallet registry. The skill does not prescribe all four every time either. It tells Claude to recommend the combination that fits the auditor's specific ask, so a request about the wallet registry points to Organization Wallets.